**Annotations, tool call observation and server provenance in finance**

Three Model Context Protocol (MCP) topics with a finance angle each map to a different group. Trust and sensitivity annotations, relevant to exposing financial tools, belong with the Tool Annotations Interest Group. Use cases involving the observation of tool calls go to the Interceptors Working Group. Server provenance and publishing metadata, which overlap with financial supply-chain and admission concerns, are Registry Working Group matters. All three are related groups of the Financial Services Interest Group (FSIG), which supplies the annotation requirements and the observation use cases.